# Pre-release checklist: Claude over InvokeModel on Amazon Bedrock

Run these checks before shipping an integration that calls Claude on Amazon Bedrock's `bedrock-runtime` endpoint and uses beta features through the InvokeModel API.

**A plain request succeeds.** Start with no betas. The `ant` CLI reaches the global endpoint, which routes dynamically across regions, once `ANTHROPIC_BEDROCK_REGION` names a region:

```bash
ANTHROPIC_BEDROCK_REGION=us-west-2 ant messages create \
  --model global.anthropic.claude-opus-5-6 \
  --max-tokens 1024 \
  --message '{role: user, content: "Hello, world"}'
```

**The raw HTTP request is well formed.** When testing with cURL, verify each piece:

- The URL carries the model ID: `https://bedrock-runtime.us-west-2.amazonaws.com/model/global.anthropic.claude-opus-5-6/invoke`.
- Signing uses `--aws-sigv4 "aws:amz:us-west-2:bedrock"`, with credentials given as `-u "$AWS_ACCESS_KEY_ID:$AWS_SECRET_ACCESS_KEY"`.
- The headers are `x-amz-security-token: $AWS_SESSION_TOKEN` and `content-type: application/json`.
- The body includes `"anthropic_version": "bedrock-2023-05-31"` next to `max_tokens` and `messages`.

**Compaction follow-ups keep their beta.** Compaction on demand, in beta on supported models, answers a summary request with one `compaction` content block. Inspect the turns after it: every request containing that block must send `compact-2026-09-04`.

**Per-message effort has both prerequisites.** This beta lets a `role: "system"` message set `output_config.effort`. If the `mid-conversation-output-config-2026-07-01` beta is absent, or the model doesn't support the feature on `bedrock-runtime`, the call can fail with the 400 error `messages.N.output_config: Extra inputs are not permitted`. Read `N` as the position of the `system` message within `messages`.